Daniel built a research bot with one enormous prompt that asks it to gather facts, check them and write them up. The prompt has become hard to maintain, and he wonders how an agent could hand parts of a job to others.

He can watch that happen in Stage 2 of the guided demo in Anthropic's `anthropics/agent-sdk-workshop` repository. Stage 2 turns on the `ENABLE_SUBAGENTS` switch, after which the agent delegates to specialists, called sub-agents. One of them is a fact-checker. Having completed Stage 1, Daniel flips the switch in `config.py` and runs `./workshop demo` from the repository root. The specialists are written as `AgentDefinition` specs in the Python file `subagents.py`, which is worth a look at this stage, although `config.py` remains the only file he edits.